The `usage` field of a Claude Managed Agents (beta) session object holds cumulative token counts, server tool use, active time and list cost. For the latest totals, fetch the session once it has gone idle.

```json
{
  "id": "sesn_01...",
  "status": "idle",
  "usage": {
    "input_tokens": 5000,
    "output_tokens": 3200,
    "cache_read_input_tokens": 20000,
    "cache_creation": {
      "ephemeral_5m_input_tokens": 2000,
      "ephemeral_1h_input_tokens": 0
    },
    "list_cost": {
      "amount": "187",
      "currency": "USD"
    },
    "active_seconds": 342.5,
    "server_tool_use": {
      "web_search_requests": 3,
      "web_fetch_requests": 0
    }
  }
}
```

These figures cover the session as a whole up to that point.